**The `call_tool({name, args})` meta-tool and cache-safe discovery**

`call_tool({name, args})` is a single stable meta-tool through which a Model Context Protocol (MCP) host can route every tool call, so that the `tools` array never changes and the provider's prompt cache is preserved. It is one of two options for hosts that use progressive discovery, the on-demand loading of tool definitions. The other is to append newly discovered definitions after the cache breakpoint rather than re-sorting the `tools` array. The host should also treat server disconnection as a conversation-boundary operation, not a per-turn one.